# A halted Claude Tag reply that a mention can continue

A request in a Slack thread may get a working indicator and then no answer, yet the thread's session is still intact and one mention of Claude carries it on. You can recognize this Claude Tag case by a notice ending `stopped Claude's response in this thread. Mention @Claude to pick up again.` That text means a person selected **Stop** on the working indicator.